**Quoting a budget figure before a full eval run**

Someone about to approve a full eval of their Claude app wants a cost figure first. A mental tally of tokens per case will not do, as such guesses regularly land 3-10× away from the truth. Mining old logs is also the wrong basis. A defensible number starts with a small real trial of one case or more, takes the `usage` data that trial reports, and scales it to the whole input set. That trial is the pilot, and skipping it is the failure mode named "guessing at cost."